**`$.process.run` in the Claude Code mods API**

`$.process.run` starts a command from a Claude Code mod's hook, where `$` is the mods API. It takes an argument list, uses no shell, and resolves when the command exits. The result is `{ exitCode, stdout, stderr }` whatever the exit code, so a nonzero code does not cause a rejection. The call does reject when the program can't start, or when it is still running at the timeout, which is 30 seconds by default. Wrap it in `try` and `catch`.

```javascript
try {
  const { exitCode, stdout, stderr } = await $.process.run(['git', 'status'])
} catch (err) {
  $.ui.toast('git status did not finish')
}
```